**Release of a held `wait` call**

Release is the end of a hold, the time during which an async tool loop on the Claude Messages API keeps a `wait` call unanswered. Either of two events triggers it: one of the running calls finishes, or the time limit passes. The loop then answers the wait call. Late results, which are the final results of calls that earlier got a running result, are placed in the very message that carries that answer. When the limit passed and nothing finished, there is no late result to include.